**What can be done once a skill or version identifier is known?**

Holding the identifier of one object in the Claude Skills API, which is out of beta, opens two actions: reading it and deleting it. With a `skill_id` alone, a developer sends `GET` or `DELETE` to `/v1/skills/{skill_id}`, calling GetSkill or DeleteSkill. Knowing the `version` as well extends the path to `/v1/skills/{skill_id}/versions/{version}`, where those two methods apply to that one version and go by the names GetVersion and DeleteVersion.